# Planning checklist: headers and limits for Claude telemetry destinations

A telemetry destination gives the Claude API an OTLP endpoint for OpenTelemetry spans, plus the headers to send with each delivery. This Python SDK call, made with admin credentials, creates one:

```python
import anthropic

client = anthropic.Anthropic()

destination = client.organization.telemetry_destinations.create(
    endpoint_url="https://gateway.example.com/otlp",
    headers={"authorization": "Bearer YOUR_OBSERVABILITY_API_KEY"},
    traces={"content_mode": "metadata_only"},
    workspaces={"type": "all"},
)
```

Check these points before you create or edit a destination.

- **Is there room?** The ceiling is 10 destinations for each organization. Disabling one doesn't free a place, because disabled destinations are counted.
- **Does the URL fit?** `endpoint_url` can be at most 2,048 characters.
- **How many workspaces will you pick?** The example covers all workspaces. If you select them individually, the maximum is 1,000.
- **Do the headers fit?** A destination takes up to 20. A name can be 128 bytes and a value 4,096 bytes, while names and values added together can't pass 16,384 bytes. Four values of the maximum size would use the whole total and leave no space for their names.
- **How does the endpoint authenticate deliveries?** On Claude Platform on AWS, rely on a request header such as `authorization` above. An IP allowlist is unsuitable there because the source addresses can change.
- **Does a proxy filter by client?** Make sure that it admits `User-Agent: Claude-Platform`, which is on every delivery request.
- **Might the host change later?** Keep the credentials available. A new host in the **OTLP endpoint URL** requires entering the header values again, and any **Traces endpoint URL** must be cleared or moved to that same host.